# Troubleshooting: trouble submitting a plugin to Anthropic's directory

This entry covers Claude Code plugins submitted to Anthropic's directory, the catalog used on claude.ai and in Cowork.

**You can't submit at all.** Check the plan first, because submitting takes a paid claude.ai plan. If the plan is Team or Enterprise, check your role as well. You need one that can submit, such as Owner.

**The plugin is refused because of what it includes.** Check whether your organization is Verified. If it isn't, the directory turns down a plugin that has certain components, such as a hook or a local MCP server. Remove them and submit the reduced plugin, or keep them and publish through your own marketplace.

**You want to catch refusals before submitting.** Run the validator with the directory profile, substituting your plugin's path:

```bash
claude plugin validate ./your-plugin --profile directory
```

This looks for problems that would get a submission refused.

**You aren't sure `--profile directory` is available.** The flag needs Claude Code v2.1.305 or later, so compare that with your installed version.

**Validation passed, but you want to know whether that is enough.** It isn't a full check. The command runs only some of Anthropic's directory checks. Work through the plugin pre-submission checklist on claude.com as a separate step.

**You don't know which parts of the plugin will load outside Claude Code.** The component support table on claude.com shows which components load on claude.ai and in Cowork. Compare your plugin against it before you open the developer portal at claude.ai/directory/manage.